**Will switching off dynamic workflows on our self-hosted Claude Managed Agents server kill the runs that are in progress? And where does the switch live?**

Open runs aren't killed. They continue until they finish or until you end each one with the `end-run` form of the `cma-server sched` command.

The switch belongs in the YAML settings file, and `.env` is the wrong place for it. Add the following and apply the change:

```yaml
workflows:
  enabled: false
```

Dynamic workflows, the beta feature in which an agent writes a script that starts many agents, are on by default. While they are off, a session can't start with an agent that still has them, so have the owners of `multiagent_20261001` agents turn workflows off on those agents beforehand.